**Pre-release checklist for a Claude Managed Agents client (TypeScript SDK)**

Go through these five items before shipping a program that drives Managed Agents sessions through the `client.beta` calls.

1. **The stream opens before the kickoff message goes out.** A session reports its progress as events on a server-sent events (SSE) stream. If the first `user.message` is sent before your consumer is attached, the agent may already have processed it and emitted events that you never receive. The safe order is:

```ts
const stream = await client.beta.sessions.events.stream(session.id)
await client.beta.sessions.events.send(session.id, {
  events: [{ type: 'user.message', content: [{ type: 'text', text: 'Hello' }] }],
})
for await (const event of stream) { /* ... */ }
```

2. **Every `mount_path` is absolute.** A file resource is mounted into the session at its `mount_path`. Write `/data.csv`, not `data.csv`.

3. **Someone owns the deletion of uploads.** A file from `client.beta.files.upload({ file })` is not garbage-collected with the session that mounted it. It stays until you call `files.delete(uploaded.id)`, so decide when that call runs.

4. **No API key appears in the system prompt or in a user message.** Text placed there is durably persisted, and it can be read through the API for as long as the session lives. Pasting a key into a prompt is therefore not a safe shortcut for giving the agent credentials.

5. **The custom tool handler checks the permission.** A custom tool is one that the agent requests with an `agent.custom_tool_use` event and your own process executes. Run the call directly only when `event.evaluated_permission === 'allow'`. Events evaluated as `ask` or `deny` must not fall into that branch, and they need handling of their own.